Gross online order value will never match the net amount paid out, and the mismatch does not signal a mistake. The dates and the amounts differ for an order, for its payout and for its fees. Because this commonly leaves unexplained gaps in a month-end close, Anthropic's Small Business plugin gives the matter its own first-class leg in the month-end-prep skill: Shopify settlement reconciliation.